**`API_TIMEOUT_MS` in Claude Code**

`API_TIMEOUT_MS` is the Claude Code environment variable that sets how many milliseconds each request attempt has to receive its response headers. The default is 600000. Raise it for slow networks or proxies. Once the headers have arrived, the variable places no limit on how long a streaming response runs.

```bash
export API_TIMEOUT_MS=900000
```